**Reconstructing the history of a Claude Security scan project**

When an older version of a scan project's threat model or other knowledge document is written back as the newest version, Anthropic's Compliance API feed logs `claude_security_knowledge_document_version_restored`. Creating, changing or deleting such a document uses the same prefix with `_created`, `_updated` or `_deleted`. Repositories are tracked as assets: adding one gives `claude_security_scan_project_asset_added`, removing one gives `claude_security_scan_project_asset_removed`, and switching its branch or directories gives `claude_security_scan_project_asset_updated`. Handing the Claude Security project to a member of the organization is recorded as `claude_security_scan_project_ownership_transferred`.